`createBarChart` in the build-dashboard skill of Anthropic's data plugin (knowledge-work-plugins) draws one Chart.js dataset with the legend hidden, `borderWidth: 1` and `borderRadius: 4`. Its `options.label` defaults to `'Value'` and `options.format` defaults to `'number'`. Without `options.colors`, the fill uses each entry of the `COLORS` array plus `'CC'`, and the border uses `COLORS` unchanged.

```javascript
datasets: [{
    label: options.label || 'Value',
    data: data,
    backgroundColor: options.colors || COLORS.map(c => c + 'CC'),
    borderColor: options.colors || COLORS,
    borderWidth: 1,
    borderRadius: 4,
}]
```